**AI-assisted development of SAP CAP projects**

For AI-assisted work on projects built with the SAP Cloud Application Programming Model, abbreviated CAP, the Claude marketplace lists a plugin aimed at that purpose. What it supplies is a server for the Model Context Protocol, known as MCP, intended for developing CAP applications with AI assistance. The plugin is named CDS MCP, and its listing is at https://claude.com/marketplace/plugins/cds-mcp.